A film festival's nightly agent compiles screening times from partner cinemas. After a new cinema was added to its fetch list, the scheduled run finished with no complaint, but the report lacked that venue entirely.

The mismatch is between two lists in Claude Managed Agents (beta): the web tool's `allowed_domains` includes the cinema, while the `limited` environment's `allowed_hosts` does not. Normally that is caught early. When an enabled web tool has an entry outside `allowed_hosts`, creating a session fails with a 400 error, and so does a session update that adds such an entry. Sessions started by a deployment, on its schedule or by a manual run, are the exception: they get created anyway, and the tool returns nothing from hosts outside `allowed_hosts`. Adding the cinema's host to `allowed_hosts` resolves it, and also opens that host to sandbox code.